**Passing trusted arguments to Claude Code skills and commands**

Arguments that a user trusts should be passed in the prompt, the Claude Code changelog advises for `claude -p` and piped runs. The advice follows from a change in version 2.1.348. If piped arguments amount to more than a single plain word, any skill or command shell line that uses them is handed to Claude to execute. The lines affected are those marked with `!`.